**`rbac_groups.retrieve`, `update` and `delete`**

`retrieve`, `update` and `delete` on `client.beta.organization.rbac_groups` are beta methods in the Anthropic Python SDK that act on one RBAC (role-based access control) group at /v1/organizations/rbac_groups/{rbac_group_id}. `retrieve(rbac_group_id)` sends GET and returns a `BetaRBACGroup`. `update(rbac_group_id, **params)` sends POST and returns the same type. `delete(rbac_group_id)` sends DELETE and returns a `BetaDeletedRBACGroup`.

```python
# client is an SDK client; params holds request parameters
group = client.beta.organization.rbac_groups.retrieve(rbac_group_id)
group = client.beta.organization.rbac_groups.update(rbac_group_id, **params)
deleted = client.beta.organization.rbac_groups.delete(rbac_group_id)
```